**I want to propose retiring a feature from the MCP spec. What do I have to write up?**

Deprecating a Model Context Protocol (MCP) feature requires a Specification Enhancement Proposal (SEP), and it must do four things:

1. Identify the feature by name and link to its definition in `schema.ts` (where applicable) and in the specification prose.
2. State the rationale against the deprecation criteria, such as supersession by another feature or a risk that cannot be mitigated in place.
3. Document the migration path, or state explicitly that none is required.
4. Specify the minimum deprecation window, the number of months (at least twelve) that the feature must remain Deprecated.

Saying nothing about migration does not satisfy the third item. For a model to follow, SEP-2577 is a worked example of a deprecation SEP.